# Glossary of renamed and redefined terms in the Usage and Cost Analytics API

These entries are for readers who know Anthropic's legacy Usage and Cost API (`/v1/organizations/usage_report/messages` and `/v1/organizations/cost_report`) and are learning the beta Usage and Cost Analytics API.

**`actor_ids[]`.** This one filter takes the place of both `account_ids[]` and `service_account_ids[]`, and it accepts the same tagged IDs.

**`actor`, `actor_type`.** These `group_by[]` values succeed `account_id` and `service_account_id`. The identity is read from `actor.user_id` or `actor.service_account_id`.

**`context_windows[]`.** The legacy `context_window[]` filter is now plural.

**`description`.** Neither `group_by[]=description` nor the `description` string from the legacy cost report exists. Structured dimensions do the job: `model`, `cost_type`, `token_type`, `context_window`, `service_tier`, `inference_geo` and `speed`. A single cost request can group by all seven.

**`limit`.** The name is old and the meaning is new. It used to count time buckets per page, and it now counts rows per page, from 1 to 1,000 with a default of 20. How many pages a report needs depends on how many combinations have data.

**`time_bucket_width`.** This was `bucket_width`, which defaulted to `1d`. The new parameter has no default, so leaving it out returns totals for the whole range, and `time_bucket_width=1d` returns daily rows. Any value makes `ending_at` mandatory, and `1m` limits a request to 24 hours.

**Terms that need no entry.** The credential and the `anthropic-version` header stay as they were. So do the names `starting_at` and `ending_at`, the `[]` suffix on array parameters, the pagination field names, the token and cost field names, and the usage endpoint's `1m`, `1h` and `1d` widths.